Firefox, LibreOffice, text editors and file managers are examples of the preinstalled Linux applications in the computing environment for Claude's computer use tool. They are the programs Claude can operate to complete a task, seeing them through screenshots and controlling them with mouse and keyboard actions that the developer's application carries out. Applications are one of five parts of that sandboxed environment; the others are the virtual display, the desktop environment, the tool implementations and the agent loop.